Amadou coordinates volunteers for a food bank and wants Claude to follow his one-page procedure for writing shift rosters. He has seen examples of packaged instructions with nested folders of code and spreadsheets, and he worries that his single page is too little to count.

One page is enough for a custom skill for Claude. Such a skill is a directory, and `SKILL.md`, which holds YAML frontmatter plus instructions, is the only file it must contain. The fuller layout shows what may be added:

```
skill_name/
├── SKILL.md        # REQUIRED
├── *.md            # Optional: more documentation
├── scripts/        # Optional: executable code
└── resources/      # Optional: templates, data files
```

Amadou can start with a directory containing just `SKILL.md`. If he later wants to include a roster spreadsheet template, it goes in `resources/`, and any executable code goes in `scripts/`.